Architects at Wen's firm review drawings together in a custom browser video tool. The layout needs to react when a colleague begins presenting a screen, when that presentation stops and when the shared content changes size.

Wen finds four screen share events in the Zoom Video SDK for Web API reference, part of the Zoom plugin's video-sdk skill in anthropics/knowledge-work-plugins. `active-share-change` reports the share's active state with `{state: 'Active'|'Inactive', userId}`. `peer-share-state-change` reports that a peer's share changed, using `{action: 'Start'|'Stop', userId}`. The two are easy to mix up, since the first has a `state` field and the second has an `action` field.

For a share that was stopped passively, `passively-stop-share` carries a `PassiveStopShareReason`. Resizing is handled by `share-content-dimension-change`, which fires when the share size changes and passes `{width, height, type}`. Wen subscribes to each one with `on(event, callback)` on the `VideoClient`.